An OTLP endpoint that sends callers on to another URL won't work as a Claude API OpenTelemetry destination, because span deliveries never follow a redirect. The remedy is to enter the redirect's target URL directly in the destination's settings. You can recognize this situation in the Claude Console by the delivery error "Redirect (status 3xx)".